**Long replies from my Claude Code assistant get split into several iMessages. I assume that's because iMessage limits message length?**

That isn't the reason. iMessage has no length cap, and the iMessage plugin for Claude Code splits outgoing text only for readability.

Two keys in `~/.claude/channels/imessage/access.json` control it. `textChunkLimit` is the threshold at which text is split, and it defaults to 10000. `chunkMode` picks the method: `length` cuts at the limit, while `newline` prefers paragraph boundaries.

```jsonc
"textChunkLimit": 10000,
"chunkMode": "newline"
```

To change the threshold from a Claude Code session, run a command such as `/imessage:access set textChunkLimit 5000`. The same `set` command accepts `chunkMode`.